MCP tasks reached more places in version 0.3.347 of the Claude Agent SDK for TypeScript. The release added these Model Context Protocol tasks for subagents, and on Bedrock, Vertex and Foundry or with telemetry off. The addition applies in sessions that use streaming input and have this variable set:

```bash
CLAUDE_AUTO_BACKGROUND_TASKS=1
```